**I'm pretty new to Zoom development. I want my app to be notified about events, and later I'd like to work with live transcripts too. Which skills in the Zoom plugin for Claude cover those?**

Those are two separate routes. In the partner-built Zoom plugin, part of the anthropics/knowledge-work-plugins GitHub repository, the `zoom-general` skill triages each query and passes it on to a specialized skill. Its routing reference sends event delivery to either `zoom-webhooks` or `zoom-websockets`. Live media and transcripts go to a different skill, `zoom-rtms`. Your event notifications therefore fall under `zoom-webhooks` or `zoom-websockets`, and your live transcript work falls under `zoom-rtms`. Both belong to the events/media stage, which the reference places last in its execution sequence, after triage, auth and the core product.